**An admin already pinned our plugin in claude.ai, and the right version is live. Does my pipeline still have to do anything? And can I unpin later?**

Send the request anyway. In the Claude Enterprise Plugins API, a pipeline pins a plugin by naming the version it wants served, even when that version is already served:

```
POST /v1/organizations/plugins/{plugin_id}

{"served_version_id": "<the version's ID>"}
```

This sets the pin through the API regardless of how it was set before. With the pin set, each upload is stored without being served, so members stay on one version while you check new builds.

Unpinning isn't possible. Every later build you want members to get has to be promoted with the same request.